The Kubernetes Secrets of a Helm-installed Claude Enterprise MCP tunnel hold its tokens, certificate authority (CA), and certificates:

- `mcp-tunnel`: CA and server certificate, stored by setup
- `tunnel-connect`: connect token
- `tunnel-setup`: setup token
- `tunnel-ca`: your own CA
- `tunnel-tls`: your own server certificate

A name changes when you replace a connect token or your own CA. Before deleting credentials during tunnel removal, list the actual names:

```bash
kubectl -n mcp-tunnel get secrets
```